Local session transcripts resume being captured at the moment a Claude Enterprise organization turns Anthropic's Compliance API back on. The restart looks forward only. Transcript content from the time the API was off was not captured, and re-enabling doesn't recover it. An organization that had the API off for an afternoon therefore has no local session transcript content for that afternoon.